**Before clearing an old sign-off to get past a refused save**

A developer on a document e-signature product cannot save a new security sign-off in claude.ai. His workaround is to clear the old one and start fresh. The old one dates from before his organization's data-handling settings stopped it from saving comments.

The old record is an attestation on the Security posture page in claude.ai, and it might have a hidden comment. That is a written answer saved before those settings applied, such as those of a HIPAA-ready Enterprise plan. It stays stored, but the page does not show it.

His workaround could cost him that text. Clearing the attestation deletes the hidden comment, and attesting again can delete it if the save is not refused. If the organization might need the comment, he contacts its Anthropic account team first, before clearing or attesting again.